While its creator was on holiday a few weeks before August 24, 2026, a Monday briefing for Anthropic sales reps went out on its own, without a hitch. The system had stopped waiting for his approval, although he still reads the messages. Every send is stored in full, letting him check what any seller got on a given date, and managers receive one roll-up of their team's recommendations. This is the Claude Code digest of field marketer Adam Ward.